**Human-presence attestation in MCP**

Human-presence attestation is an idea for distinguishing interactive clients from headless agents in the Model Context Protocol (MCP). In the roadmap last updated 2026-11-16 it is only under discussion. It may come into scope as the Agent Identity Working Group forms, along with other agent identity concerns, but it is not among the deliverables listed for the period. The two listed deliverables in that priority area are Demonstrating Proof of Possession (DPoP) and agent identity and delegation.